Claude Haiku 5.5 is the most recent model in the Haiku line on Claude Platform. It is the suggested starting point when an application needs the lowest latency and price, as in real-time applications, high-volume intelligent processing and subagent tasks. Anthropic documents three kinds of change for Claude Haiku 5.5: breaking changes, new features and behavior differences. A developer with existing Claude API code therefore has three things to review before adopting it.